# Worked example: a coffee roaster plans its content with Claude

A roaster with two cafes, a wholesale business and an online shop has added the Claude Small Business plugin, which needs a Pro, Max, Ultra, Team or Enterprise plan. The plugin's skills are instruction sets for specific tasks, and three of them handle content.

**Setup.** Because the skills start from defaults for a typical small business, the owner opens a new conversation and types:

```
Customize the "small-business" plugin for me based on my company.
```

Claude asks what the business does, who works there and what is hardest at the moment. It rewrites the defaults and returns a file card, where the owner selects **Save plugin**. The skills now carry the roaster's industry, team size, priorities and preferences.

**Plan.** The `content-strategy` skill reads the sales data, finds what is and isn't selling, and drafts a content plan that pushes the winners.

**Campaign.** With an approved brief in hand, the owner runs `canva-creator`, which uses Canva, HubSpot, Shopify and Square by default. It builds the posting calendar, social designs, captions and email copy. Generating designs or staging sends may call for a higher tier in the connected tool. If the roaster's tier lacks a feature, the skill says so and offers a workaround.

**Upkeep.** Afterward, `social-content-engine` keeps the social calendar filled with on-brand posts in the owner's voice, ready for approval.

At each stage the skills only draft, propose and stage. No post is published and no email is sent until the owner approves it.